A Claude Code hook that targets `"bash"` will never run, even though the letters spell the right tool. The cause is the lowercase first letter: Claude Code compares tool names with case taken into account, and its tools are named `Bash`, `Edit`, `Write`, and `Read`, each starting with a capital. If a hook fails to fire, check the capitalization in its `matcher` field against the exact tool name.